Two MCP (Model Context Protocol) authentication situations got new handling in Claude Code 2.1.193, released June 25, 2026. If servers need authentication when Claude Code starts, a startup notice directs the user to `/mcp`. If a tool call comes back with a 401 or 403 status, Claude Code runs the auth helper again and reconnects without manual action. The helper that gets re-run in this case is the MCP `headersHelper`.